The Admin API lets code manage three things in a Claude Console organization, the kind of organization used for building with the Claude API. Those three are members, workspaces, and Developer API keys. A workspace is where a request to Claude runs and where the files and batches it creates stay. A Developer API key calls Claude in one workspace or several.